**`systemctl reload claude-runner-egress`**

`sudo systemctl reload claude-runner-egress` applies edits to the nftables egress rule on a Linux VM that runs a Claude Code self-hosted runner behind the self-hosted Agent Proxy (public beta). Run it after you change `/etc/claude-runner-egress.nft`:

```bash
sudo systemctl reload claude-runner-egress
```

Use reload rather than stop or restart. Either of those stops the runner, and you then have to replace the VM. A reload also closes direct Anthropic API access that was opened with `nft add element` and not written into the file.